Twelve manufacturers using an equipment-manual chatbot passed the eligibility check. As a shortcut, a developer proposes flagging one profile, calling it "approved," and attaching it to all twelve.

On Claude Platform, a zero data retention (ZDR) eligibility mark covers only the end customer who was checked, so a marked user profile is never reused for anyone else. Each manufacturer needs its own profile and its own mark, set in `policy_attestations` with the `platform-efs-attestation-2026-11-05` beta. The chatbot then sends that profile's ID on each request for that manufacturer.

The mark is also a statement. It tells Anthropic that the company established the customer's eligibility as its terms require and, if the terms require records, that the company holds them. Anthropic might audit those records. The developer stores one profile ID per manufacturer beside its recorded check result.